Changes that interceptors make to an outgoing Claude request are already in place when a custom HTTP client picks it up. The Anthropic SDK passes the request through the outbound, or "before", code of every registered middleware, and the HTTP client comes after the last of them. Replacing that client at creation, for example through `fetch` in TypeScript or `option.WithHTTPClient()` in Go, changes what sends the request and leaves the middleware chain in effect. A custom HTTP client is therefore no way to bypass middleware.